The key metrics summary is a template in the financial-statements skill of Anthropic's finance plugin. It has six rows: revenue growth, gross margin, operating margin, net margin, OpEx (operating expenses) as a percentage of revenue, and effective tax rate. Five of the rows show a current value, a prior value and the change in percentage points (pp). Revenue growth is the exception, appearing only in the change column as a percentage.